All the Claude requests in a Go command-line tool for release notes go through `client.Messages.New`. Its author now wants each commit summary returned in a fixed shape and hopes to hand a struct to that same method.

Structured outputs, which make Claude's response follow a schema, are the right feature, and the Claude Go SDK offers two routes to them. Passing a struct as the schema is in beta in Go, so it uses `client.Beta.Messages.New`; there the SDK generates and transforms the JSON schema from the struct and unmarshals the response into it. The stable `client.Messages.New` takes a raw JSON schema instead.

The author can therefore move this one request to the beta method and pass the struct, or stay on the stable method and write the summary's fields out as a JSON schema.